AppLocker and App Control for Business (formerly Windows Defender Application Control) need a rule that allows Claude Desktop when either one enforces application control on a Windows fleet for Claude for Government. The rule should identify the app by publisher or by package family name, `Claude_pzs8sxrjxfjjc`, rather than by path. It should also match any version, so that it keeps matching as the app updates.